# Spot the error: names and shapes in Managed Agents permission settings

Every item contains one slip made while configuring permission policies, the beta settings in Claude Managed Agents that control which tool calls can run. The correction follows each slip.

**1. Python SDK:** `"permission_policy": "always_ask"`
The policy is an object with a `type` field: `"permission_policy": {"type": "always_ask"}`.

**2. Python SDK:** the policy is written directly beside `"type": "agent_toolset_20260401"`.
A toolset-wide policy goes one level down, in the entry's `default_config.permission_policy`, within the agent's `tools` configuration:

```python
{
    "type": "agent_toolset_20260401",
    "default_config": {"permission_policy": {"type": "always_ask"}},
}
```

**3. Java SDK:** `default_config.permission_policy`
Java uses camelCase, so the path is `defaultConfig.permissionPolicy`.

**4. PHP SDK:** `mcp_server_name` and `mcp_servers`
PHP follows the same convention as Java: `mcpServerName` and `mcpServers`.

**5. Go SDK:** `McpServerName`
That is the C# spelling. Go writes `MCPServerName`, and its server list is `MCPServers`.

**6. C# SDK:** `MCPServers`
That is the Go spelling. C# writes `McpServers` and `McpServerName`. The two languages agree on `Tools`, `Name` and `DefaultConfig.PermissionPolicy`.

**7. A wiki note:** "Fable models support permission policies, but Mythos models don't."
Both families do. The supported Fable models are `claude-fable-5-2`, `claude-fable-5-1` and `claude-fable-5`. The supported Mythos models are `claude-mythos-5-2`, `claude-mythos-5-1`, `claude-mythos-5` and `claude-mythos-preview`.